Two runs of the same Claude API agent can transmit identical, full-length histories on every turn and still end with very different bills. In the cheaper run, the part of each request that had been stored earlier was billed at the model's cache-read rate, well below the base input rate and different for each model. Nothing was omitted from the requests; only the price of the repeated tokens moved. The difference between the runs is that one had prompt caching turned on.